Whether a plugin version can go live in Anthropic's directory depends on how its scan ended. A version that is ready to be published is one that passes every check. A version waiting for someone at Anthropic to read and clear it is held for a reviewer, and it can't go live before that clearance. A version for which the developer portal lists broken rules is one that doesn't pass. These three outcomes are the states of a finished scan.